The host server of the Sentry autofix quickstart (`managed-agents/sentry-autofix`) takes two further steps after it opens a pull request for a Claude Managed Agents session. First, it replaces the session's repository token, which stops the session from pushing again. Second, as a backstop, it inspects the branch once more when the session ends. If later commits would not pass its checks, or if the branch can't be read, the host closes the pull request.